**I'm scripting the final rollout of a corrected tunnel ID across three Docker Compose hosts. We supply our own server certificate. Parallel or sequential, and which hosts?**

Sequential. For a Claude Enterprise MCP tunnel with your own server certificate, applying the change is the last deployment step, after checking the certificate, renewing it if needed, and correcting any added hosts. On Docker Compose, apply it on each host whose `.env` or token changed, one host at a time. If only two of your three hosts had an edit, those two are the ones to update.

For a Kubernetes install, you apply the change in the cluster instead. Finish by testing the tunnel with a tool call. On a research preview tunnel in claude.ai, this requires release 3.0.0 or later.